Missed edits and false alarms are both possible when captured requests are compared locally to find out why a Claude model with preserved thinking, such as Claude Haiku 5.5, lost earlier reasoning. A miss occurs when a capture left out the edited part of the request or when media changed behind an unchanged URL. A false alarm occurs when a difference is one the API tolerates. Only one thing is free of both errors and counts as ground truth: the Claude API's own response.